**Q: Reviewing a pull request: the author sets `Type` on `ToolSearchToolRegex20251119` to an enum value with the same name as the class. Looks redundant. Safe to delete?**

Keep it. For tool search in the Claude API C# SDK, `Type` must be set explicitly, even though the value repeats the class name. The declaration is:

```csharp
new ToolUnion(new ToolSearchToolRegex20251119
{
    Type = ToolSearchToolRegex20251119Type.ToolSearchToolRegex20251119
})
```

This differs from tools such as the memory tool, which is declared as `new ToolUnion(new MemoryTool20250818())` with no properties set. While you are reviewing, check the client path too: tool search is non-beta, so the request belongs on `client.Messages.*` with types from `Anthropic.Models.Messages`.